Verify, branch, acknowledge: a Python route that receives Claude Managed Agents webhooks follows that order. A failed verification ends the request with status 400, and a handled event ends it with an empty 204.

```python
@app.route("/webhook", methods=["POST"])
def webhook():
    try:
        event = client.beta.webhooks.unwrap(
            request.get_data(as_text=True),
            headers=dict(request.headers),
        )
    except Exception:
        return "invalid signature", 400

    data = event.data
    match data.type:
        case "session.status_idled":
            notify_user(client.beta.sessions.retrieve(data.session_id))

    return "", 204
```

In this Flask example `notify_user` is application code. The beta SDK's `unwrap()` does the verifying, and `match data.type:` does the branching.